**Don't roll back over this error**

Minutes after a gardening-advice app's workspace was pointed at the team's own cloud bucket, a test call to Claude came back with a 503. The release engineer reached for the rollback command.

Checking the error code comes first. On Claude Platform, when a workspace uses customer-owned storage in Enterprise Frontier Safeguards (EFS, in beta), Messages API requests can return a 503 error with the code `storage_not_ready`. The response to that code is to try again in a minute.

The test requests themselves have two requirements. They use a credential for the workspace being checked, and they carry no sensitive data, so a prompt about watering tomatoes works. Once they go through, the engineer lists `slab/` in the bucket to confirm that new objects arrive, then waits 10 more minutes before sending real traffic.